**What `sandbox.filesystem.allowWrite` does**

`sandbox.filesystem.allowWrite` is a Claude Code setting that adds paths where sandboxed commands can write. It extends access beyond the working directory, the per-user temp directory, and any directories added with `--add-dir`, `/add-dir`, or `permissions.additionalDirectories`. It fits the case where a subprocess such as `kubectl` or a build tool needs to write outside the project. Avoid listing directories on `$PATH`, system configuration, and shell startup files, because code written to those places can run outside the sandbox later.